"Tool use" is a module in the Claude Academy course "Claude with Amazon Bedrock". Its earlier lessons cover tool functions, JSON Schema for tools, handling tool use responses, running tool functions and sending tool results. Later lessons turn to multi-turn conversations with tools, adding multiple tools, batch tool use, structured data with tools, flexible tool extraction and the text editor tool. The quiz on tool use follows the text editor tool lesson.